**`book_room`: a data-changing tool in the MCP Python SDK**

`book_room` is a fictional example tool, written for version 2 of the MCP Python SDK, that books a meeting room. Its annotations mark it as changing data by adding only. It catches `httpx2.RequestError` (from `httpx2`, an HTTP library that comes with the SDK) when the API doesn't reply, and it raises a `ToolError` telling Claude not to retry if there was no reply or a status of 500 or higher. The API call is left out:

```python
@mcp.tool(
    annotations=ToolAnnotations(
        read_only_hint=False, destructive_hint=False
    ),
)
async def book_room(room_id: int, day: date, hour: int) -> dict[str, Any]:
    """Book a room for one hour. Use an id from find_available_rooms."""
    try:
        response = ...  # use await api.post() to send the booking
    except httpx2.RequestError:  # the API didn't reply
        response = None

    if response is None or response.status_code >= 500:
        raise ToolError(
            "The booking may or may not have gone through. "
            "Do not retry or book another room. Ask the person to check."
        )
```